The head of legal at a fast-growing company wants quicker AI approvals, so he asks to switch his team's settings to the boldest level. His existing routing rule still sends every issue to the general counsel.

Those two settings pull against each other, and the `/ai-governance-legal:customize` skill in Anthropic's anthropics/claude-for-legal repository tells Claude to say so. If a change would make the practice profile internally inconsistent, Claude is to flag the tension and ask which setting the user wants.

The skill gives two examples. One is his situation: an aggressive risk posture combined with escalation set to "everything goes to the GC". The other pairs "EU AI Act in scope" with "no systems flagged for the EU". The choice between the conflicting settings is left to him.